**`default_config` and `configs`: mixing policies in Claude Managed Agents**

`default_config` sets the behavior of all tools in a Claude Managed Agents toolset, and `configs` overrides it for individual tools. Together they let one entry in an agent's `tools` array mix permission policies:

```json
{
  "type": "agent_toolset_20260401",
  "default_config": { "permission_policy": { "type": "auto" } },
  "configs": [
    { "name": "bash", "permission_policy": { "type": "always_ask" } },
    { "name": "web_fetch", "enabled": false },
    { "name": "web_search", "enabled": false }
  ]
}
```

This entry uses `auto` (server evaluation of each call) by default, requires approval for `bash`, and turns both web tools off.